If Ctrl+End takes you to Z100000 on an Excel sheet, that sheet counts as roughly 2.6 million cells: 26 columns times 100,000 rows. Repeating the calculation on every sheet and summing the products gives the workbook's total used cells, the measure used to gauge file size risk for Claude for M365. The estimate can overstate the real data, because formatted empty cells push the last cell further out.